**How should I organize the files in a TypeScript MCP server? Everything is in one file right now and it's getting long.**

The SDK v2 guide in the mcp-builder skill of Anthropic's anthropics/skills repository proposes this split:

- `src/index.ts` holds the `createServer()` factory, which builds the server, and the transport selection.
- `src/api.ts` holds the upstream API client and error messages.
- `src/tools/` holds one `registerXxxTools(server)` function per domain.
- `src/constants.ts` holds `API_BASE_URL` and `CHARACTER_LIMIT`.
- `scripts/smoke.ts` is a self-check client.
- `dist/` receives the build output, with `dist/index.js` as the entry point.

The project root, named `{service}-mcp-server/`, also contains `package.json`, `tsconfig.json` and `README.md`.